Mac Disk Cleaner is a plugin for Claude, listed in the Claude marketplace at claude.com/marketplace/plugins/mac-disk-cleaner. Its job is to free up disk space on a Mac. According to its listing, it does this in three ways: it clears caches, it finds large files, and it gives smart storage recommendations. The listing also states that Mac Disk Cleaner works in any language.